**Q: How do I find out which tools Claude has in the channel I'm in? (Claude Tag)**

Ask it directly, in the channel or direct message (DM) that you want to check:

```
what can you access from here?
```

The question is useful because access in Claude Tag depends on the place. Claude can do the basics in any channel or DM, but the tools it can use differ from one space to another, and so does where it keeps what it learns. An answer you got in one channel may therefore not describe a different channel or a DM, so ask again in the space where you plan to work.